# Worked example: a day of code-analysis traffic on Claude Mythos 5.2

A verified organization runs a code-analysis job on Claude Mythos 5.1 and wants to estimate the effect of switching to `claude-mythos-5-2`. Its daily usage is 30 million uncached input tokens, 200 million prompt cache read tokens, and 5 million output tokens.

**Step 1: apply the prices per million tokens (USD).**

| Item | Claude Mythos 5.1 | Claude Mythos 5.2 |
|---|---|---|
| Input, 30M | 30 × $10 = $300 | 30 × $8 = $240 |
| Cache reads, 200M | 200 × $0.25 = $50 | 200 × $0.20 = $40 |
| Output, 5M | 5 × $50 = $250 | 5 × $40 = $200 |
| Total | $600 | $480 |

With token counts held equal, these three items cost $120 less each day. The same rates apply to a move from Claude Fable 5.1 to Claude Fable 5.2. Cache read prices differ by model, so don't reuse $0.20 or $0.25 for other models.

**Step 2: check request sizes.** The largest repository snapshot is 650k tokens, which fits the default 1M token context window of Claude Mythos 5.2. The longest report is 90k tokens, below the ceiling of 128k output tokens for each request.

**Step 3: check rate limits.** The team plans to run the old and new models side by side for a week. Claude Mythos 5.2, Claude Mythos 5.1, and Claude Mythos 5 share one combined limit, so both runs count against it. A Fable team would see a different result, because Claude Fable 5.2 has its own limit, separate from the one that Claude Fable 5.1 and Claude Fable 5 share.